**Broad error handling for Claude API calls in PHP**

Failures in a PHP call to the Claude API fall into groups. If the API sent an error, either as a response or as an event within a stream, catch `APIStatusException`. If the client timed out or the connection failed before a response came back, catch `APIConnectionException`. When one handler should take both groups, the Anthropic PHP SDK's class is `APIException`. A dropped stream is outside even that class and needs separate handling.

```php
try {
    // call the Claude API
} catch (\Anthropic\Core\Exceptions\APIException $e) {
    // status errors, stream error events, connection failures, timeouts
    // not a connection that drops mid-stream
}
```